**Q: What does a tool I defined myself look like when the Managed Agents API sends the agent back? Are `properties` and `required` guaranteed to be there?**

It appears in the `tools` array as a custom tool, with `type: "custom"`, a `name`, a `description` and an `input_schema`. The `input_schema` is a JSON Schema for the tool's input parameters and has `type: "object"`. Neither of the other two keys is guaranteed: `properties` is an optional map or null, and `required` is an optional array of strings or null.

```json
{
  "type": "custom",
  "name": "lookup_order",
  "description": "Look up an order by its id.",
  "input_schema": {
    "type": "object",
    "properties": {"order_id": {"type": "string"}},
    "required": ["order_id"]
  }
}
```

This shape is returned by the beta endpoint `POST /v1/agents` (header `anthropic-beta: managed-agents-2026-04-01`).